Lucas, a mobile developer, joins a new company and hears at standup that Claude now checks everyone's pull requests for bugs. With his first change nearly ready, he asks what he must install or set up so that his work gets reviewed too.

He needs to do nothing. The company uses Code Review, a Claude Code feature that became generally available to Claude Team and Enterprise organizations on October 15, 2026. An admin does the setup by enabling Code Review in the Claude Code settings, installing the GitHub App and selecting repositories. Once it is enabled, reviews run automatically on new pull requests, and developers need no configuration. Provided his repository is among those the admin selected, Lucas opens his pull request as usual and the review runs.